**What does a `null` in `next_page` mean? Did my request fail?**

*First week with Claude Managed Agents. I listed my sessions, got results, and the response has `"next_page": null`. Is something broken?*

Nothing is broken: you have reached the end of the list. Most Claude Managed Agents (beta) list endpoints use the `page` / `next_page` cursor scheme, and in their responses `next_page` holds one of two things. When more results exist, it is the cursor for the following page, an opaque value that you pass back in the `page` query parameter. When no more results remain, it is `null`.

A real failure looks different. It arrives with an HTTP error status and a JSON body containing `type`, `error` and `request_id`.